**Glossary: identifiers and features from the Claude Platform's July 2026 updates**

**`cmek_preserve`.** An Access Transparency event that records a content preservation. On July 10, 2026, its documentation was expanded with a filter example, an example event payload and two preservation reason codes, `policy_violation_investigation` and `csae_report`. The update also made clear that the event is written in either case: when a human reviewer initiates the preservation and when an automated safety pipeline does.

**Dreams.** A research preview feature. Its supported models grew on July 10, 2026 to include Claude Fable 5 and Claude Sonnet 5.

**`effort`.** In Claude Managed Agents, a level that could be set on an agent's model configuration starting July 22, 2026. It is passed inside the `model` object when the agent is created.

**`event_deltas[]`.** A query parameter that opts a Claude Managed Agents stream into previews of text as the model generates it. The session-level stream, `GET /v1/sessions/{session_id}/events/stream`, gained it on June 30, 2026. On July 22, 2026, the thread stream, `GET /v1/sessions/{session_id}/threads/{thread_id}/stream`, accepted it too, which made a subagent's text visible during generation. The preview on any connection was limited to the thread that connection was reading.

**`expires_at`.** The field in the Admin API's List API Keys response that gives a key's expiration. It arrived on July 8, 2026, together with the option to set an expiration when creating a key in the Claude Console.